Kwame manages laptops for an engineering consultancy. The device inventory shows Claude Desktop at several different versions, and a few machines from an early trial were already set up to use a cloud provider. He wants to know what to update before people start signing in.

A move from Claude Enterprise to Claude Desktop on 3P (Claude Desktop on a third-party inference provider) needs the latest Claude Desktop release on each device. Two version floors also apply:

- A device moving from an earlier third-party configuration to the Enterprise Admin Console should be on 5.11492.0 or later before its user signs in, because earlier releases migrate fewer items.
- Session export needs 4.23118.0 or later on both devices involved.

Kwame updates the trial laptops first and asks those users to hold off signing in. Version requirements change between releases, so he rechecks them before rollout.